**`ManagedAgentsTextBlock\Type::TEXT` in the Claude PHP SDK**

`Anthropic\Beta\Sessions\Events\ManagedAgentsTextBlock\Type::TEXT` is an example of a single-case enum that the PHP SDK for Claude API version `2026-10-21` removes. Nearly all of these were the required `type` of a Managed Agents class under `Anthropic\Beta`. Each such property is now a string whose default is its one value, and comparisons use the string:

```php
// Before
$event->type === Type::AGENT_MESSAGE->value;

// After
$event->type === 'agent.message';
```

An optional property, like the `type` of `Anthropic\Beta\Environments\BetaPackages`, keeps its enum.